**Q: I'm putting together a slide for leadership and want a number on how many companies feel held back by technical debt. Is there one in Anthropic's Code Modernization Playbook?**

There is. Anthropic's Code Modernization Playbook cites a survey conducted by Protiviti, which it describes as recent, in which nearly 70% of organizations named technical debt as a primary inhibitor of their ability to innovate. For the slide, attribute the finding to Protiviti rather than to Anthropic, and keep the qualifiers: the share is "nearly 70%" and technical debt is "a primary inhibitor" of innovation. The playbook presents the statistic under rising technical debt and security risks, one of the three trends that it says block digital transformation.